`message.content` holds the content blocks of a non-streaming Claude Messages API response, as returned by `messages.create` in the Anthropic Python SDK, and each block has a `type`. The Claude Cookbook notebook "Low latency voice assistant with ElevenLabs" gets the reply from `claude-haiku-5-5` out of it by keeping only blocks whose `type` is `"text"` and concatenating their `text` values into one string:

```python
print("".join(b.text for b in message.content if b.type == "text"))
```